**What to record before fixing history edits**

To show later that a fix kept Claude's reasoning intact, measure one test slice first. Note what share of its conversations have a prefix break, where an edit to sent content makes later `thinking` blocks fail the preserved-thinking check on models like Claude Opus 5.5, and note the turn of each conversation's first break. If the current harness has an eval score, write it down, treating it as clean only when its runs saw no 400s from that check. The break share and first-break turns form the migration baseline.